**Public key discovery for `v1a,` webhook signatures (MCP Events)**

The `v1a,` verifying key is the ed25519 public key with which a gateway checks an MCP server's optional identity signature on webhooks. The MCP Events extension (SEP-3415, created 2026-10-05) says it MUST be discovered from an origin the client already authenticates, never from the challenge or delivery body. The key is published on the server's Server Card, which the gateway fetches from the same origin it connects to for MCP. The gateway MUST NOT use keys from a card hosted on another origin or reached through a cross-origin redirect.